**Why Run check and connect is disabled for a Claude Tag gateway**

An admin registering a Claude Tag gateway may find that **Run check and connect** can't be clicked. The button waits for a confirmation that the gateway, your own service in front of internal systems, turns away every token whose subject is outside your organization. The rejection may rely on the `tenant` claim, on the subject prefix, or on an explicit list of allowed subjects. If the gateway does none of these, don't confirm. If it does, select the checkbox labeled **This gateway checks that each token's subject belongs to your organization**, and the button becomes available.